A field technician consults a long PDF service manual through an app built on the Claude API. When Claude describes a repair step, he wants to flip straight to the right pages of the manual, but the app only shows the answer, and he ends up scrolling through the whole file.

Citations solve this for PDF documents. They let Claude reference the parts of a provided document behind its answer, and the app's developer enables them with `"citations": {"enabled": True}` (Python) on the PDF's document block. Each citation for a PDF includes `start_page_number`, marking where the cited text begins, and `end_page_number`, marking where it ends. The app can print that page range next to each step. These two fields apply to PDFs; plain text sources return character positions in place of page numbers.